"All passing," reads the update from the agent team at a piano rental business. The developer who runs the login service and the delivery-scheduling tools asks what was covered.

For workload authorization grants, the JWTs that a self-hosted Claude Managed Agents deployment trades for access tokens, the operator's tests try two checks on the authorization server. The `agent_id` test expects `invalid_grant`, and the `scope` test expects `invalid_scope`. The remaining checks, such as `typ`, `aud`, `exp`, `jti`, and `resource`, go untested, so the developer confirms them in the configuration. A self-signed grant or client assertion must fail on its signature.

The MCP server that hosts the tools gets two trials of its own:

1. Swap two letters near the end of a working token and send it.
2. Send a valid token that was issued for another audience.

Each must be answered with `401`.